**Need Claude Code in the terminal, not the desktop app. Team has Macs, Linux boxes and Windows laptops. Install commands?**

Claude Code offers four terminal install routes. Pick the one that matches each machine.

macOS or Linux:

```
curl -fsSL https://claude.ai/install.sh | bash
```

Windows PowerShell:

```
irm https://claude.ai/install.ps1 | iex
```

Homebrew:

```
brew install --cask claude-code
```

WinGet:

```
winget install Anthropic.ClaudeCode
```

Once the install finishes, go to any repo and start Claude Code by running:

```
claude
```

One difference matters when choosing for a team: native installs update themselves in the background, while Homebrew and WinGet installs do not auto-update and have to be upgraded periodically with the package manager.